Someone who keeps sales data in Close CRM and wants Claude to reach that data, and also act on it, can find a connection for this in the Claude marketplace. The listing promises secure access covering both sides of the work: getting at the sales data and taking action on it. That marketplace entry is simply named Close, and its tagline reads "Connect Claude to Close CRM to securely access and act on your sales data."